**Q: Our Windows fleet has the standard Claude Desktop package, and the offline `.msix` I downloaded has the same version number. What's the overall procedure for switching?**

For Claude Desktop on third-party (3P), a same-version swap means removing the standard package and then provisioning the offline one, the package with the VM workspace bundle and Claude CLI binary built in. Copy the offline `.msix` to each device, then work through these six steps in this order, on a single device first:

1. Check where each user's data is.
2. Quit Claude Desktop.
3. Back up each user's data.
4. Remove the standard package.
5. Provision the offline package.
6. Check the result.

Several steps have stop conditions under which you contact your Anthropic representative. From removal until provisioning succeeds, nobody may sign in, sign out, or restart the device.